**Three claims about Claude Code and your data, checked**

*"It uploads my repository."* False. Claude Code runs on your machine and reads source files there. What reaches the API is limited to the portions needed for the task at hand, and no whole-repo index or upload takes place. There are two cases in which you send a conversation to Anthropic yourself: filing a report with `/feedback`, and opting to share your session transcript after a survey. Any code in that conversation goes along with it.

*"My code trains Anthropic's models."* Not under your organization's Team or Enterprise terms, which keep both code and conversations out of model training. This changes only if your organization has chosen to provide its data for model improvement, such as by way of the Development Partner Program. Separately, feedback you submit with `/feedback` may be used to improve Anthropic's products and services.

*"I can't guarantee it stays out of my .env file."* You can. Claude Code already confines itself to the files it needs rather than scanning everything in the repo. To turn that into a hard block, put a Read deny rule in `.claude/settings.json`, for example:

```
"Read(.env*)"
```

Once a file is denied, Claude cannot read it, even if you request it by mistake.